**Q: I like to know a connector's surface before adding it. What tool names does Windsor.ai for Social Media expose?**

The Claude marketplace listing for Windsor.ai for Social Media names 18 tools. Thirteen begin with `get_`, two begin with `create_`, and the remaining three are `contact_windsor`, `execute_action` and `list_actions`. In alphabetical order, the full set is:

```
contact_windsor
create_custom_field
create_destination_task
execute_action
get_connector_authorization_url
get_connector_connect_info
get_connectors
get_current_user
get_custom_fields
get_data
get_destination_setup_info
get_destination_tasks
get_destinations
get_fields
get_options
get_subscription_url
get_windsor_login_url
list_actions
```

None of the tool names refers to a particular platform, although the connector covers Instagram, Facebook, TikTok, YouTube, LinkedIn, Threads and Google Business Profile.